Change came incrementally for the teams whose Claude Cowork adoption Anthropic documented. A single leap did not remake their way of working; every team began with one step and continued from there. Anthropic summarizes this in its guide "Deploying Claude across your organization," which says of those teams: "They each took one, then kept going."